Model Builder is a managed-agent template in Anthropic's GitHub repository anthropics/financial-services, kept in the directory `managed-agent-cookbooks/model-builder`. It builds four kinds of financial model: DCF (discounted cash flow), LBO (leveraged buyout), 3-statement and comps (comparable companies). Its output is a file artifact, meaning the model is delivered as a file that the agent writes.